Cache reads in Claude prompt caching are charged as a percentage of the model's base input price, and the percentage comes in three tiers. Claude Opus 4.7 pays 10%, which is $0.50 per million tokens on its $5 input price. Claude Opus 5.6, Claude Opus 5.5, Claude Sonnet 5.6, and Claude Sonnet 5.5 pay 5%. Claude Fable 5.2, Claude Mythos 5.2, Claude Fable 5.1, and Claude Mythos 5.1 pay 2.5%. No single cache read price holds across all Claude models.